**Resumed session points at files that don't exist**

*One of our runners crashed mid-session. The session came back on another machine, but Claude kept referring to absolute paths that aren't there. What happened?*

Your runners most likely disagree on `--base-dir` or `--capacity`. In a Claude Code self-hosted environment (public beta on Team and Enterprise plans), when a runner dies mid-session the server requeues the session and another runner picks it up. That runner derives the checkout path from its own flags, not from the dead runner's: `--capacity 1` checks out directly under `--base-dir`, while a higher capacity uses per-session worktrees. If either value differs, the working directory changes, and absolute paths the agent recorded earlier in edits, tool calls or its notes lead nowhere. Set identical values across the environment.